An analyst leaves a long Claude Code conversation open while he sits in meetings, then returns to find that its history has been replaced with a summary he never asked for. What he saw is idle compaction. When a long conversation is left idle while it is on the one-hour TTL, the lifetime of its prompt cache entries, Claude Code can compact it. Compaction swaps the message history for a shorter summary. If he would like to decide for himself when that happens, he can turn idle compaction off by setting `idleCompaction` to `false`, which requires Claude Code v2.1.290 or later. He can then run `/compact` himself at a natural break, such as between tasks.